Analysts at one agency leave Claude Desktop open for days, and their administrator wants new versions and changed settings to take hold within a known time instead of chasing people by email. Claude for Government has two separate deadlines on the admin portal's **Config** page.

**Restart deadline for updates** sets how long a downloaded update can wait before Claude Desktop restarts to install it, from 1 to 72 hours.

**Restart deadline for configuration changes** sets how long a member can put off restarting after the app detects a configuration change, from 0 to 336 hours (14 days). It applies to Claude Desktop 1.40609.0 or later, and earlier versions ignore it.

Each uses Claude Desktop's own default unless set. He might choose 24 hours for updates and 8 hours for configuration changes, both within range.